**Letting only the support team try a new plugin**

Say a support team should test a plugin while the rest of a Claude Enterprise organization goes without it. Leave the organization-wide installation value at `not_available`. Find the team's group ID through `GET /v1/organizations/rbac_groups`, using a key with `read:rbac_groups`. Then assign that group a value such as `auto_install` through the Plugins API. The endpoint is `POST /v1/organizations/plugins/{plugin_id}/installation_settings/{target}`, and the group's `rbac_group_` ID fills in `{target}`.